**Working agentically**

Working agentically, in the Claude Academy course AI Fluency for Scientists (beta), means handing an AI a whole workflow and knowing whether the result can be trusted. The course contrasts this with chat. In a chat the user directs every step, so the AI saves time only while the user is there. The course teaches both parts of agentic work: how to hand the workflow over and how to judge what comes back.